**`~/.claude/remote/plugins/`**

`~/.claude/remote/plugins/` is the folder on the remote machine where Claude Desktop places copies of plugins and skills for SSH sessions. Desktop copies most of the user's enabled user-scope plugins there, along with most of the plugins and skills enabled on the user's Claude account. The copies aren't redacted. Any secret inside those files reaches the remote machine too, and that includes a secret in a plugin's `.mcp.json` file.